**Our Google Cloud org has the `constraints/iam.allowedPolicyMemberDomains` policy enforced. Will that interfere with CMEK for Claude?**

Yes. That constraint is domain restricted sharing, and when your Google Cloud organization enforces it, it blocks the grant that gives Anthropic's service account access to your Cloud KMS key. That grant is a required step in setting up customer-managed encryption keys (CMEK) with Google Cloud KMS, so deal with the constraint before you begin.

You have two ways to resolve it. One is to add a project-level exception. The other is to allow Anthropic's Cloud Identity customer ID under the constraint. To take the second route, contact Anthropic and ask for the ID.